On Monday, a ferry operator's status page could read the settings for `#harbor-crew`. On Tuesday the same Python call fails with "not found," although Claude is chatting in that channel:

```python
client = anthropic.Anthropic()

channel = client.beta.organization.claude_tag.slack_channels.retrieve(
    "slch_011CZkZmRt4vNq8sHbYw2KdX"
)
```

The likely cause is a changed ID. In the Claude Tag API, a beta for Claude Enterprise organizations only, exactly two events change a channel's `slch_` ID or a workspace's `slws_` ID, and the old one then returns `404`. The first is removal: the channel or workspace is removed and set up again. The second is replacement: someone sets a channel up again in claude.ai while read-only mode is off, which can replace its record.

To get the current ID, call List Slack Channels with Slack's own IDs as `slack_workspace_id` and `slack_channel_id`.